**Q: I'd love for my gadget to show a clock and greet me by name, but it has no idea what time it is or who I am. Does Claude's desktop app tell it anything when it connects?**

It does. Under the Hardware Buddy BLE Protocol, the Claude desktop app sends two one-shot messages on connect. One is a time sync, an array holding epoch seconds followed by the timezone offset in seconds:

```json
{ "time": [1775731234, -25200] }
```

The other is the owner message, which carries the user's first name from their account:

```json
{ "cmd": "owner", "name": "Felix" }
```

Since the owner message has a `cmd` field, the desktop expects an ack: `{"ack":"owner","ok":true}`.